Badges reading "set here" or "inherited" would help the team leads at a print-on-demand shop understand Claude's Slack settings. The front-end developer needs a rule for choosing each badge.

The rule is the source type in `sources`, which the Claude Tag API (beta, Claude Enterprise organizations only) returns when a channel is read with `include_inherited` set to `true`. There are four types:

| Type | Meaning |
|---|---|
| `slack_channel` | The channel's value, with `slack_channel_id` |
| `slack_workspace` | From the workspace, with `slack_workspace_id` |
| `slack_default` | The organization's Slack defaults, set in claude.ai |
| `default` | The built-in value, because no level sets one |

Only `slack_channel` earns "set here". The last two deserve separate labels despite their similar names: `slack_default` is a value that the organization chose, while `default` is one that nobody set. For `instructions`, the source is a list.